A shopper browsing a bicycle parts store without logging in types, "Where is the chain I ordered last week?" Amara, who maintains the store's assistant, needs it to answer with something more useful than a generic outage message.

The `/scaffold-commerce-agent` command in Anthropic's commerce-builder plugin covers this case directly: a read that needs a signed-in customer but arrives on an anonymous session, with order history for a guest as its example. The backend raises its own exception. Left unmapped, any raise would reach the model as the executor's `unavailable_text`, so Amara maps hers in `domain_error`, the method on `BaseToolExecutor` in `commerce-common/commerce_common/execution.py`. The mapping tells the model to ask the customer to sign in. Her executor subclass is then passed as `executor_class=` to the agent, the SDK toolset, or `build_server`.